Before a Claude message can reference a stored PDF, the program needs that PDF's file ID. In Python the ID arrives as `uploaded.id` on the upload result, next to `uploaded.size_bytes`, which gives the byte count. The file can be supplied as a `Path` or as the tuple `("report.pdf", open("report.pdf", "rb"), "application/pdf")`. The call producing this result is the Files API method `client.files.upload`, which needs no beta header on Anthropic SDK 0.124.0 and newer.

```python
import anthropic
from pathlib import Path

client = anthropic.Anthropic()
uploaded = client.files.upload(file=Path("report.pdf"))
print(uploaded.id, uploaded.size_bytes)
```